Maximum, 75th percentile, median, 25th percentile and minimum are the five statistics that must appear at the foot of a peer comparison table, one value per column. For forward EV/EBITDA (enterprise value over estimated Next Twelve Months EBITDA), the illustrative summary reads 15.2x, 14.1x, 13.8x, 12.5x and 11.2x. The rule is stated as "The statistical summary (max/75th/median/25th/min) is MANDATORY" and flagged CRITICAL in Task 3 (Valuation Analysis) of the initiating-coverage skill, part of Anthropic's financial-services GitHub repository.